Claude Haiku 5.5 has a context window of 1M tokens and a max output of 128K tokens. Its base price starts from $0.10 per million input tokens and from $0.50 per million output tokens. Those figures compare with the older Claude Haiku 4.5, which has a 200K-token context window, 64K tokens of max output, and a base price of $1 input and $5 output per MTok (million tokens).